**Getting a better markdown conversion from Claude**

Someone who wants a document reformatted into markdown can type a single line, such as "Convert report.pdf to markdown", and Claude would handle it fine. The outcome is probably much better when the instructions are detailed, have been thoroughly tested, account for edge cases and spell out the formatting wanted. A Model Context Protocol (MCP) server can supply instructions of that kind as a prompt, so the user does not have to write them.